# How to make a managed MCP server work on an SSH host's files in Claude Desktop

A local (stdio) MCP server listed in Claude Desktop's `managedMcpServers` runs on the user's device, even during an SSH remote session, where the Claude Code engine is on the host. Its tools read and write the device's files. When only Code sessions use the server and it has to work on the host's files, deliver it in a plugin from one of your plugin marketplaces instead.

1. **Confirm SFTP on the host.** Claude Desktop needs it to copy the plugin.
2. **Test the command on both machines.** It must work on the host and on the device, where local Code sessions start it.
3. **Check two settings.** `isLocalDevMcpEnabled` must be `true` and `allowedPluginMcpServers` must be unset, or the session can refuse the plugin's local servers.
4. **Inspect the plugin for secrets.** Anything in its `.mcp.json` reaches each device that installs it and each host used for a remote session.
5. **Set tool permissions again.** The server's `toolPolicy` stays behind, so set permissions for the plugin server to keep it.
6. **Count what remains in `managedMcpServers`.** Removing the last entry makes Code sessions load again the MCP servers that users define in Claude Code's own configuration.
7. **Plan for opt-outs.** An `installationPreference` of `"required"` stops users from turning the plugin off in the app, but their own Claude Code settings can still turn it off.

Avoid the shortcut of copying the managed server into Claude Code's configuration on the host. A server there that shares a managed server's name never loads, and the session shows no message about it.